Anthropic's claude-for-legal skill `/claim-chart` asks the user for the jurisdiction and forum, meaning the state and court, and tells Claude to flag which authority controls. The governing rules are not uniform. Pattern jury instructions differ: CACI in California, NYPJI in New York, the federal circuits' pattern charges, and state-specific variations. In patent mode, Patent Local Rules differ among N.D. Cal., E.D. Tex., D. Del., the ITC and the PTAB.